A developer on a podcast-editing app is hand-writing a compose file so Claude can reach her internal audio tools, and she is unsure where the proxy expects its settings and certificates. MCP tunnels (research preview on Claude Platform) define this in the quickstart's `mcp-proxy` service:

```yaml
  mcp-proxy:
    image: us-docker.pkg.dev/anthropic-public-registry/images/mcp-proxy@sha256:d243d30642d39857a0579e465cb3b9bf3ae7c1141e83143bb6856777a31467a5
    volumes:
      - ./config/mcp-proxy.yaml:/etc/mcp-gateway/config.yaml:ro
      - ./data:/data:ro
    restart: unless-stopped
```

The image is pinned by sha256 digest instead of a tag. Both mounts end in `:ro`, so they are read-only. Note the rename in the first one: the host file `config/mcp-proxy.yaml` appears inside the container as `/etc/mcp-gateway/config.yaml`. The second exposes the local `data` directory as `/data`, which is where the proxy config looks for `/data/tls.crt` and `/data/tls.key`.